**Q: New to this. I think I can run the tests for the commerce-agents Messages API shopping runtime without an Anthropic API key. Is that true?**

It's true. The tests for `shopping_agent_runtime` in anthropics/commerce-agents run without any credentials, because they script the model with `commerce_common.testing.FakeClient`:

```bash
pytest shopping-agent/runtime-messages-api/tests
```

Credentials matter when you run the agent itself. The runtime's default client reads `ANTHROPIC_API_KEY` from the environment, or alternatively a token and a base URL. If you prefer to supply your own client, the `ShoppingAgent` constructor accepts an optional `client` argument, which `docs/deployment.md` describes.